A cluster administrator is asked by the biology department to confirm which machines a new design project will run on, because the project's written description has a blank for it. The description is the declared use case template from the Binder Gauntlet guide in Anthropic's anthropics/life-sciences repository.

In that template, named protein engineers, computational biologists and structural biologists use the program's model from Claude Code. They use it to drive open-source protein-design and structure-prediction software on compute that the organisation controls. The sessions are interactive, and the GPU steps run as batch jobs on that compute.

The bracket she has to resolve offers three options: a Kubernetes cluster with GPU nodes in the organisation's own tenant, an on-premises Slurm cluster, or GPU workstations. She keeps what describes her site, since the statement must be accurate for the organisation.